# A Python script that inspects the sign-in with Claude discovery document

Because signing in with Claude is in beta and its endpoints and parameters can change, a short script that compares the published configuration with an app's assumptions is useful. This one uses only the Python standard library.

```python
import json
from urllib.request import urlopen

URL = "https://identity.anthropic.com/users/.well-known/openid-configuration"

with urlopen(URL) as r:
    doc = json.load(r)
with urlopen(doc["jwks_uri"]) as r:
    key_set = json.load(r)

for field in (
    "token_endpoint",
    "grant_types_supported",
    "token_endpoint_auth_methods_supported",
    "code_challenge_methods_supported",
    "id_token_signing_alg_values_supported",
    "request_uri_parameter_supported",
):
    print(field, doc[field])
```

The second request loads the signing keys from `jwks_uri`, which points to `https://identity.anthropic.com/users/jwks.json`. Fetching them this way replaces hardcoding them.

Here is what to expect from the printed fields. The token endpoint is `https://auth.claude.com/v1/oauth/token`. It handles two grants, `authorization_code` and `refresh_token`, and three ways of authenticating a client: `private_key_jwt`, `client_secret_post`, and `none`. The only code challenge method is `S256`. Fields that the loop skips are similarly narrow: the response type is `code`, the response mode is `query`, and `authorization_response_iss_parameter_supported` is `true`.

For ID tokens, the script shows `ES256` and `RS256`, of which a given app uses one. Algorithms for authenticating at the token endpoint sit in a different field, `token_endpoint_auth_signing_alg_values_supported`, with `ES256`, `ES384`, `ES512`, `PS256`, `PS384`, `PS512`, `RS256`, `RS384`, `RS512`, `ML-DSA-44`, `ML-DSA-65`, and `ML-DSA-87`.

The final line reports `request_uri_parameter_supported` as false. Don't treat that as a failed check if your app sends pushed authorization requests, since those continue to work. The value means only that `auth.claude.com` won't retrieve an authorization request from a URL on your own server.